A command-line tool for drafting release notes should show Claude's words as they are written, then report how many tokens the draft used. Its author works in Rust and wants to know how to pull the text out of each incoming piece.

With the Anthropic Rust SDK, currently in beta, the tool opens a stream, fetches events with `try_next()`, and calls `text_delta()` on each one. A text delta is a chunk of new text, and the method returns an `Option`, so `if let Some(text)` prints only when there is text.

```rust
let mut stream = client.messages().create_stream(params).accumulate().await?;
while let Some(event) = stream.try_next().await? {
    if let Some(text) = event.text_delta() {
        print!("{text}");
    }
}
let message = stream.final_message().await?;
println!("\n{} output tokens", message.usage.output_tokens);
```

Once the loop ends, `final_message()` supplies the message, and `message.usage.output_tokens` holds the count to report.